`/v1/agents`, `/v1/sessions` and `/v1/environments` are the endpoints covered by the data handling status of outcomes in Claude Managed Agents (beta), the feature that has a session iterate until a grader's rubric is met. That status has two parts. HIPAA: not eligible. Zero data retention (ZDR): not eligible, except for self-hosted Managed Agents under Legacy ZDR.

```text
/v1/agents
/v1/sessions
/v1/environments
```